The tool's handler, the Go function that executes a tool when the Claude API Go SDK's beta tool runner calls it, can also act as an approval gate. For code already built on the runner, the check goes in that function, which denies the tool call when approval is missing. There is then no need to rewrite the program as a manual tool use loop.